The owner of a language-learning app has two questions that sound alike to her. How many new people used the app this month, and how often did her site show up on Google? She is unsure whether one set of data answers both.

They come from different places, and the Windsor.ai for Web Analytics plugin for Claude has a skill for each. The google-analytics-4 skill analyzes Google Analytics 4 (GA4) data for a website or app, including sessions, users, new users, engagement and conversions, also called key events. The google-search-console skill analyzes a site's organic Google Search performance: clicks, impressions, CTR (click-through rate) and average position. Her question about new users belongs to google-analytics-4, and her question about appearing in search results is an impressions question for google-search-console. Both skills work through Windsor.ai.